Moving a tool-using workload from immediate calls to asynchronous bulk processing does not mean giving up any of Claude's server tools. A set of data-analysis requests can still run code, a set of article summaries can still fetch pages, and other requests can search the web, use tool search, reach MCP connectors or call the advisor. All six are supported in requests submitted through the Message Batches API.